**What does the BlockchainQuery plugin for Claude actually do?**

BlockchainQuery is a plugin listed in the Claude marketplace. According to its listing, it gives Claude real-time access to blockchain data across 60+ networks. The data reaches Claude through Pocket Network's decentralized RPC gateway. RPC stands for remote procedure call, the way a program sends a request to a blockchain network and receives an answer. Because the lookups are live, Claude can fetch something such as a balance or a block at the time you ask for it.